**Q: Just hit `Ctrl+C` by accident and my long Claude Code prompt vanished. Recoverable?**

Yes, on Claude Code v2.1.288 or later. Leave the prompt box empty and press `Up` once, and the draft you just cleared comes back.

What happened is that `Ctrl+C` clears the prompt input when no operation is running. Be careful not to press it again, because a second `Ctrl+C` exits Claude Code.

This single-press recovery applies right after clearing, while the prompt is still empty. Recovering a draft after you've already sent a message or command is also done with `Up`, but that case needs v2.1.292 or later.